The Claude Code self-hosted Agent Proxy (public beta), when installed on a VM, needs a Linux VM with an x86-64 or 64-bit Arm CPU, separate from your runners. Have these values ready for the setup steps:

* the proxy's address and port
* your runners' address range
* the network you connect from
* each host, port, and private certificate authority (CA) that sessions call

Running the proxy in a Kubernetes pod follows its own set of steps.